Pagination is handled for you when a Python script reads a Claude Enterprise organization's plugins: a plain `for` loop keeps going past the first page, because the Anthropic Python SDK requests more pages as needed. Each item exposes attributes such as `id` and `name`. The Plugins API method that gives this behavior is `client.organization.plugins.list()`, which requires the `read:plugins` scope.

```python
import anthropic

client = anthropic.Anthropic()

plugins = client.organization.plugins.list(owner_type="organization", limit=20)

# The loop pulls in later pages by itself.
for plugin in plugins:
    print(plugin.name, plugin.id)
```